A link from an answer to its evidence is only useful if the target exists. On the Claude API there is a way to be sure of that for documents included in a request: references are converted by the API into set response formats, and the quoted passage in `cited_text` is extracted by the API directly. Because the API handles both steps, the pointers always lead to valid locations in what you supplied. This guarantee belongs to the citations feature.